**We pushed `artifactsDeviceAccessEnabled` to our Windows machines, and the camera still doesn't work in live artifacts. What did we miss?**

On Windows, Claude Desktop on third-party (3P) gives live artifacts (interactive pages saved on the device) the camera only from the next start of the app after it has received the key. Have users restart Claude Desktop. The camera also doesn't work on Windows if **Keep only your organization ID and restrictions on disk** is on in the Enterprise Admin Console. Confirm too that the key is `true` and devices run 20.3155.0 or later.

Warn users about one surprise. With the key on, Windows can also ask them to let Claude use the camera when they only choose a microphone in Claude Desktop, for example to dictate a message.